The `defer_loading` property, which postpones loading a tool until tool search surfaces it, belongs inside `configs` for `computer_toolset_20260801` and `browser_toolset_20260801` in the Claude Messages API. Set it member by member and use one value across all enabled members, since tool search loads and expands the toolset as one definition. Mixed values among enabled members return an `invalid_request_error`. So does placing the property on the entry, as in this rejected example:

```json
{
  "type": "computer_toolset_20260801",
  "defer_loading": true
}
```